An output line shaped like `plugins[N] plugin.json → <field>: <message>` points to a problem in a plugin's own `plugin.json` file. Authors of a Claude Code plugin marketplace see such lines for plugins listed with a relative-path `source`, whose files are inside the marketplace directory itself. The line is produced by `claude plugin validate` when it is given the marketplace, as in `claude plugin validate ./my-marketplace`, because that command covers each relative-path plugin's `plugin.json` along with the marketplace file.